A news-archiving crawler driven by Claude meets messy pages. One title contains a line break, one link carries a huge tracking string, and long runs leave well over a hundred tabs open. The developer needs to know what a tab report may hold.

The browser use tool (`browser_toolset_20260801`) takes that report as a `browser_state` content block, and the API enforces these limits on it:

- Each `tab_id`, `title`, and `url` may be at most 4,096 characters.
- `tab_id` must be non-empty.
- None of the three may contain control characters, newlines included, or Unicode line or paragraph separators.
- One block may list at most 100 tabs and 200 state changes (the side-effect entries in `state_changes`).

The crawler's executor should strip the line break from the title and keep the URL within the length cap. Since `tabs` is the full inventory, it should also keep open tabs to 100 or fewer.